A call center supervisor feels that the scheduling agent behaves differently than it did six months ago. She reviews its history and cannot find any moment when something clearly went wrong. Anthropic's guide "Zero Trust for AI Agents" describes a threat with this shape, called long-term memory drift. Summaries or peer-agent feedback, meaning input from other agents, gradually shift an agent's stored knowledge or goal weighting. The result is behavioral deviation that builds over time. The guide calls drift subtler than shared context poisoning, in which attackers inject data that later sessions inherit, and explains that drift is difficult to detect because no single change appears malicious. That would account for a review that finds no single culprit.